**Q: Should I strip the old thinking blocks out of `messages` before testing preserved thinking on the Claude API? What does a correct test request look like?**

Keep them. The preserved-thinking check verifies replayed thinking blocks against the conversation you send, so the measurement call needs the complete history with every block verbatim. It also needs the beta header and an explicit behavior:

```http
POST /v1/messages
anthropic-beta: thinking-binding-controls-2026-08-01

{"model": "<the target model>", "max_tokens": 4096,
 "thinking": {"type": "adaptive", "block_binding": {"prefix_mismatch_behavior": "drop_block"}},
 "system": ..., "tools": [...],
 "messages": [ ...the full history with thinking blocks replayed verbatim... ]}
```

Put the model you are migrating to in `model`, and include `system` and `tools` as production sends them, since both are part of what gets compared.